**Does a Linux Zoom desktop app need a toolkit wrapper?**

A developer writing a Linux desktop app on the Zoom SDK, which is itself written in C++, works in C++ with either of two toolkits. The difference is whether a wrapper sits between the code and the toolkit. With Qt, C++ is native. With GTK, the C++ code goes through a wrapper called GTKmm. This distinction appears in the Qt vs GTK comparison table of "SDK Wrappers and GUI Integration", a guide shipped with the partner-built Zoom plugin in the knowledge-work-plugins repository from Anthropic.